**Running Retool admin work from Claude Chat or Code**

Managing users, configuring resources and running admin operations in a Retool workspace can be done directly from Claude Chat or Code, by the account given on a Claude marketplace page. What makes this possible, the page says, is a direct link between Claude and the workspace; its wording is "Connect Claude directly to your Retool workspace." The plugin that offers this link is listed under the name Retool.